**A beekeeping advisor that sticks to bees**

A farm-supply business offers subscribers a Claude-powered advisor that discusses beekeeping and no other field. Subscribers phrase questions however they like, and replies appear exactly as Claude wrote them. The developer figures that a single topic is restriction enough.

Claude Platform's promptable and non-promptable classifications turn on what end customers can do. A domain or company-data assistant is promptable if end customers can ask in their own words and get Claude's answers as written, even when it covers one field or only their company's documents. The advisor is therefore promptable as built.

Such an assistant is non-promptable only if it does all of the following: answers solely from sources the developer controls, checks each reply against them, and declines everything else. For the advisor, that means answering from the business's own beekeeping guides, checking every reply against them, and declining other requests.